The handoff is the skill that the claude-tag-oncall README recommends starting with when a team adopts @Claude for oncall in Slack. At the end of a rotation, someone runs it by hand once with "run the oncall handoff". The outgoing oncall corrects the report, and the incoming oncall asks questions in the thread. The README's reasons are that this is low risk and shows quickly whether Claude is reading the right sources. Afterwards the team asks @Claude to schedule it, for example "run the handoff every Monday 09:00", so it runs by itself at every rotation change.